An e-sports statistics site wants to route each message that Anthropic flags to the right chat channel. Analysts use personal keys, the website uses a workspace key, and a nightly job runs as a service account.

On Claude Platform, the `actor` field of a message read in the beta Safety Cases API separates these senders by type:

| Sender | `actor` type | Fields |
| --- | --- | --- |
| Personal key or user sign-in | `user_actor` | `user_id`, `email_address` |
| Workspace key | `api_actor` | `api_key_id` |
| Service account | `service_account_actor` | `service_account_id` |

Routing analysts by email is fragile. In an organization without a parent organization, `email_address` is always `null`, and it can be `null` elsewhere too. A `user_actor` also points to the account rather than to the person who wrote the prompt. The router needs a fallback for `actor` being `null`, which means that no sender was recorded.